**Q: Since adding a second tool and removing `tool_choice`, is `next(block for block in response.content if block.type == "tool_use")` still safe in my Claude agent?**

It can miss work. That Python expression returns only the first `tool_use` block, which is Claude's request to run one tool. When a model such as `claude-opus-5-6` has multiple independent tool calls to make, it might return several `tool_use` blocks in a single Claude API response. These are parallel tool calls, and your agentic loop must handle each one. Replace `next(...)` with iteration over the whole content array:

```python
for block in response.content:
    if block.type == "tool_use":
        result = run_tool(block.name, block.input)
```

Here `run_tool` is your own function that executes the named tool. Collect a `tool_result` for every block, then return them all together in one user message.